**Am I right that KERNEL uses a Claude agent internally to spot sudden jumps in customer usage?**

Yes. KERNEL says that usage on its browser infrastructure can surge quickly, often right after a customer deploys. It uses environment variables in Claude Managed Agents vaults, which securely store credentials for agents, to connect its agent directly to the databases where it tracks usage and customer conversations. According to KERNEL, the agent pulls 30 days of daily usage in seconds and flags surges as they happen. It also helps the KERNEL team confirm with customers that the activity is intended.